The beta header below applies to the Message Batches API, where it lets supported Claude models produce up to 300k output tokens.

```
output-300k-2026-03-24
```

Nine models support it: Claude Opus 5.5, Claude Opus 5, Claude Sonnet 5.5, Claude Sonnet 5, Claude Haiku 5.5, Claude Opus 4.8, Claude Opus 4.7, Claude Opus 4.6 and Claude Sonnet 4.6. Claude Fable 5 does not appear among them, and its stated max output is 128K tokens on the synchronous Messages API.